An existing UMAP embedding is left alone, and a missing one is computed with Scanpy's `sc.pp.neighbors` and `sc.tl.umap`. That check on `adata.obsm` comes after the trained veloVI model's latent time (pseudotime from velocity) is saved as the column `latent_time`, its velocity as the layer `velocity`, and scVelo's velocity graph is computed from that layer. These post-training steps belong to `run_velocity_analysis`, the pipeline function in the veloVI reference of the scvi-tools skill within Anthropic's bio-research plugin.

```python
adata.obs["latent_time"] = model.get_latent_time(n_samples=25)
adata.layers["velocity"] = model.get_velocity(n_samples=25)
scv.tl.velocity_graph(adata, vkey="velocity")
if "X_umap" not in adata.obsm:
    sc.pp.neighbors(adata)
    sc.tl.umap(adata)
```